Anthropic's skill-creator skill, in the claude-plugins-official repository, says where newly drafted assertions go. Claude adds them to the `eval_metadata.json` file kept for each test case and also to `evals/evals.json`, the file holding the test prompts. At the same stage, Claude explains to the user what the results viewer is going to show: the qualitative outputs of the runs and the quantitative benchmark. Assertions here are the checks that each run's output is graded against.